**Plan mode in Claude Code**

Plan mode is where Anthropic's Claude Code team recommends starting complex tasks, and pressing Shift+Tab cycles into it. The idea is to pour effort into the plan so that Claude can one-shot the implementation. A typical run has four steps: enter plan mode, refine the plan, switch to auto-accept edits, and let Claude execute.